**Delete Skill Version on Claude Platform on AWS**

On Claude Platform on AWS, Delete Skill Version (listed in the Claude API's beta reference) is sent to a regional host, `aws-external-anthropic.$AWS_REGION.api.aws`. curl signs the request with SigV4 through `--aws-sigv4`, using the AWS access key ID and secret access key. Headers carry the session token and the workspace ID.

```bash
curl https://aws-external-anthropic.$AWS_REGION.api.aws/v1/skills/$SKILL_ID/versions/$VERSION \
    -X DELETE \
    -H 'anthropic-version: 2026-10-21' \
    --aws-sigv4 "aws:amz:$AWS_REGION:aws-external-anthropic" \
    --user "$AWS_ACCESS_KEY_ID:$AWS_SECRET_ACCESS_KEY" \
    -H "x-amz-security-token: $AWS_SESSION_TOKEN" \
    -H "anthropic-workspace-id: $ANTHROPIC_AWS_WORKSPACE_ID"
```